**Approved, with no plans for EFS or Enterprise Data Controls**

Some Claude Platform companies apply only so that internal teams can reach supported Covered Models (models that require data retention) under existing Legacy zero data retention. For them the terms in the Verification Portal are optional. Skipping leaves the door open, since the company can come back and accept if it later wants Enterprise Data Controls or the beta Enterprise Frontier Safeguards feature. Accepted or skipped, each eligible **Internal use** organization ends up with the data retention exemption.